`@synced` identifies a Claude Code plugin that you or your organization turned on for your claude.ai account and that Claude Code then downloaded. It is on unless the manifest sets `defaultEnabled: false`, where that setting applies, or a settings file disables it:

```json
{
  "enabledPlugins": {
    "team-guide@synced": false
  }
}
```

One exception overrides this: disabling the plugin yourself has no effect when your organization marks it as required.